**Did older managed agent tool configurations break on August 19, 2026?**

Requests that configured a Claude Managed Agents tool with nothing more than `name`, `enabled`, and `permission_policy` continued to work after that day's update. The reason lay in how entries were matched to tools: identification ran on `name`, and no `type` value was demanded. Developers on the typed SDKs had one thing to look at, because the entries there turned into a separate type per tool. All of this concerned the `configs` array inside `agent_toolset_20260401`.